**Python call for listing Claude Academy enrollments?**

*Need the method name and a sensible sort order for a recurring sync.*

With the latest Python SDK and an Enterprise Admin API key that has the `read:academy` scope in `ANTHROPIC_API_KEY`:

```python
client = anthropic.Anthropic()

enrollments = client.organization.academy.enrollments.list(
    order_by="updated_at", order="asc", limit=1000
)
```

Each enrollment is one member's record in one Claude Academy course. Sorting by `updated_at` ascending puts the enrollment that changed longest ago first. That order suits a recurring sync, because your next run can start at the last enrollment you read and fetch only what changed. The Admin API offers this endpoint to Claude Enterprise organizations without HIPAA readiness enabled.